**Q: What request fetches the token a Zoom Linux transcription bot uses to get into external meetings?**

That is the OBF token, and the "Transcription Bot (Linux)" guide in the partner-built Zoom plugin for Claude obtains it from the Zoom REST API with a POST request:

```bash
curl -X POST "https://api.zoom.us/v2/users/{userId}/token?type=obf&ttl=7200" \
  -H "Authorization: Bearer YOUR_ACCESS_TOKEN"
```

The path contains a `{userId}` placeholder, the query string sets `type=obf` and `ttl=7200`, and the request is authorized with an access token in an `Authorization: Bearer` header. This token is separate from the JWT token, which authenticates the Zoom Meeting SDK itself. The bot later supplies the OBF token in the `app_privilege_token` field when it joins the meeting.